**Inherited a migration ticket with no details**

*The ticket just says "move to Claude Fable 5.2." Before I touch any prompt wording, what are the opening two tasks?*

Task one is an effort comparison. Effort sets how much the model thinks, how many tool calls it makes, how long a turn takes and how many tokens it uses. Set `effort` to `high` explicitly, even though `high` is the default for Claude Fable 5.2 on the Claude API, then run your evals at `medium` and `xhigh` as well.

Task two is reading everything you carry over: system prompts, skills, agent files, memory files, notes and harness text. Remove or test practices designed for earlier models, such as standing instructions to delegate or lines telling the model to think less.